The sector-overview skill in Anthropic's anthropics/financial-services GitHub repository lists its trigger phrases, the wordings in a request that call the skill up, in the description field of its SKILL.md file. There are six of them: "sector overview", "industry report", "market landscape", "sector analysis", "industry deep dive" and "thematic research". The skill, part of the market-researcher agent plugin, produces industry and sector landscape reports.